# Review of a draft directory sync plan for Claude for Government

A colleague drafted this plan for connecting directory sync (SCIM provisioning), which imports users and groups from the agency's identity provider.

> 1. Generate the SCIM token, select Done, and look it up again tomorrow.
> 2. Route "All Staff" to Operations Bureau, then route "Research Staff" to Research Office.
> 3. Map "Managers" to Owner. It includes most Owners and several other people.
> 4. Correct any wrong roles by hand on Users.

**Step 1.** The token will not be there tomorrow, since it is shown once. In the tenant view of the web portal, a tenant administrator goes to **Identity and access**, opens **SCIM provisioning**, copies the SCIM base URL, and selects **Generate token**. The token has to be copied before **Done** is selected.

**Step 2.** The order is backwards. **Provisioning rules** send groups to organizations, and the earliest match wins. Everyone in Research Staff is also in All Staff, so they would land in Operations Bureau. Add the narrower Research Staff rule first.

**Step 3.** This is the wrong group to begin with. **Group mappings**, which appears under **People** in an organization's admin view once sync is connected, ties directory groups to seat tiers and roles, and provisioned members then hold those values on **Users**. Role mapping should start from a group whose membership is every Owner and no one else, mapped to Owner.

**Step 4.** Hand corrections may not survive. With sync connected, the directory is the source of truth and can overwrite a manually set role or seat tier. Fix the group in the provider or the mapping instead.